Four differences matter to anyone who set up the older Linear integration from claude-cookbooks. The agent and its environment are now defined and created in a new way, the Anthropic webhook arrives at a new route, configuration comes from a different file, and installation is limited to certain Linear workspaces. Apart from these, the claude-cookbooks README says the bridge works as it did before. These are the changes that came with moving the Linear × Claude Managed Agents example to the claude-quickstarts repository.